Picture a Claude support agent that looks up customer records and writes case notes but has no payment duties. Its notes should identify a card by the last four digits when a reference suffices, hold a complete account, card or government ID number only if the task needs it in full, and be written after checking who will read them. Those instructions are the opening three sentences of the "Payments, account numbers, and financial records" system prompt block, which is why Anthropic advises using it for such agents as well.